**If my MCP server drops SSE connections deliberately, what stops clients from hammering it with reconnects?**

The `retry` field does. SEP-1699, the Model Context Protocol (MCP) proposal created on 2025-10-22 for the Streamable HTTP transport, says the server SHOULD send a server-sent event (SSE) with a `retry` field that indicates how long the client should wait before reconnecting. The aim is to prevent excessive reconnecting or polling.

The obligations differ in strength on each side. Sending `retry` is a SHOULD for servers, while honoring it is mandatory: clients MUST respect the field. The field is part of the SSE standard. Because SEP-1699 is kept as a historical record of the accepted design, consult the current MCP specification and changelog for authoritative requirements.